**I left `max_wait_seconds` off the wait tool, and Claude sent `wait` without a timeout. How long am I supposed to hang on?**

With neither value set there is no limit, so consider choosing one yourself. For async tools on the Claude API (on models that support them), the limit for holding a wait call, meaning leaving it unanswered, is the smaller of Claude's `timeout_seconds` and the tool's `max_wait_seconds`. With 120 and 600, for instance, it is 120 seconds.

Keep caching in mind when picking a number: a wait that outlasts the cache's lifetime loses the cache. The limit also applies to a single wait, and Claude can call `wait` again afterward. Abandoning a job that never finishes requires ending that async call.